**Does the set of keys in a Claude analytics row change with what I group by? I'd like to define a fixed type for it.**

The layout stays the same. Every row from the beta Usage and Cost Analytics API has three parts. The `starting_at` and `ending_at` fields give the period covered. The `group` object holds every dimension, and any dimension you didn't list in `group_by[]` is present with the value `null`. The third part is the metrics object.

Its name depends on the endpoint: `GET /v1/organizations/analytics/usage` calls it `usage`, and `GET /v1/organizations/analytics/cost` calls it `cost`. Make the fields in `group` nullable, since even a grouped dimension is `null` on rows that have no value for it.